After a community fundraiser wraps up, its volunteer organizer, Grace, wants to close off the five or six Claude chats she shared with helpers. She has been scrolling through her history, opening conversations one at a time to find them.

On Free, Pro, Max, or Ultra plans, Claude offers a single list for this job. Grace goes to Settings > Privacy, finds the **Privacy settings** section, and clicks "Manage" next to **Shared chats**. The **Shared chats** modal shows each chat with its title, date shared, and link. She clicks "Unshare" beside each fundraiser chat. Doing so revokes access to the last snapshot she shared for that chat, a snapshot being the view of the conversation that people open through the link.